Anthropic's evaluation of dynamic filtering, published on February 17, 2026, tested web search on Claude Sonnet 4.6 and Claude Opus 4.6 with and without the feature, which has Claude run code to filter search results before they reach context. No other tools were enabled. Across two benchmarks, BrowseComp and DeepsearchQA, Anthropic found that dynamic filtering improved performance by an average of 11% while using 24% fewer input tokens.